**Our repo turns on a Claude Code plugin that I don't want. If I uninstall it, do I remove it for my teammates too?**

Only if you pick that option. When the repository's `.claude/settings.json` enables a plugin and you try to uninstall it, either with **Uninstall** on the **Installed** tab of `/plugin` or with `/plugin uninstall`, Claude Code asks which outcome you want:

- **Disable for me** writes `false` for the plugin in your `.claude/settings.local.json`. The plugin remains installed for the project.
- **Uninstall for everyone** removes the plugin from the shared `.claude/settings.json`.

For your situation, choose **Disable for me**. It records your opt-out in the local settings file and leaves the plugin's entry in the shared project file as it is.